At an advertising agency, any developer can request a certificate for any hostname from a shared internal issuer. The engineer connecting the campaign analytics server to claude.ai plans to use that same issuer for convenience.

The plan opens a hole in an MCP tunnel in Claude Enterprise. With the "Your own server certificate" option, the tunnel trusts the certificate authority (CA) that you add to it. Someone who holds one of the tunnel's connect tokens, and who can obtain a certificate for the tunnel domain from that CA, can impersonate your proxy (`mcp-proxy`). A shared issuer makes the second condition easy to meet.

Dedicate a CA to the tunnel instead. Create a self-signed root CA in your certificate system, add its `ca.crt` to the tunnel with an Owner, and issue the proxy's `tls.crt` and `tls.key` directly from it.